**Q: We're A/B testing server-side `fallbacks` on the Claude API, and the flag is evaluated per request. Will that clash with message threads?**

Yes. Evaluate the flag once per thread instead. Message threads (beta, header `message-threads-2026-08-12` on every request) let the Messages API hold a conversation briefly so that later requests send only new messages. On the Claude API, a thread needs `fallbacks` on all of its requests or on none of them. If your flag flips mid-conversation, the request that adds the field, or the one that omits it, returns a 400 with `error_code` `thread_fingerprint_mismatch`.

Only presence is locked. The value of `fallbacks` may differ between requests, so you can test two fallback configurations inside one thread. To go from having the field to not having it, or the reverse, start a new thread.